Searching `state.json` for the word "warning" returns nothing, yet the developer of a Claude-based sailing weather briefer is sure that one of his run folders was unreadable when the eval report was built.

He is looking in the wrong place. In Claude API hillclimb evals, the adapter's `load()` function returns three diagnostic fields in memory:

```ts
warnings?: string[],
errors?:   string[],
trace_stats?: object[],
```

`build-report.mjs` prints them to stderr under `--check`, and that is the only place they appear. Before it writes `state.json` or `report.html`, it strips all three, because they can contain absolute paths and filesystem error text.

To confirm his suspicion, he runs `build-report.mjs` with `--check` and reads stderr. A clean-looking report or state file under hillclimb state schema v2 says nothing about whether the adapter raised warnings or errors.